**`The connection to Claude Code ended`**

The Claude Code VS Code extension shows this message after it sent your message to the `claude` process and the connection closed, without an error, before the process acknowledged or finished it:

```text
The connection to Claude Code ended. Your message may not have been processed. Send it again.
```

The extension has no way to tell whether the message was processed, so it asks for a resend. Before v2.1.336, the text began `The connection to Claude Code ended before this message completed`.